**First week on this project. What steps get a new email domain's sign-outs and device events into the Compliance API Activity Feed, and when do they begin?**

Those are account-level activities, recorded only for members on domains your parent organization has verified. Follow the **Verify your domain(s)** step in [Set up single sign-on (SSO)](https://support.claude.com/en/articles/13132885-set-up-single-sign-on-sso). Recording begins when the domain is verified, and earlier activity is not backfilled.

Verify every subdomain on its own, since `example.com` does not cover `eu.example.com`. Before starting, find out whether the parent organization requires SSO. If it does, verification extends that requirement to everyone on the domain, members or not, and people missing from your identity provider cannot sign in.